**When Claude Code connects to an Azure resource**

The first prompt you send is the point at which Claude Code connects to your Azure resource on Microsoft Foundry. It learns that it should use Foundry from the environment, where it finds `CLAUDE_CODE_USE_FOUNDRY` along with the remaining Microsoft Foundry variables, so those must be set before launch. With them in place, change to the project directory and start the CLI with this command:

```bash
claude
```